**Can Claude citations be combined with caching, batches and token counting?**

*Planning a pipeline that asks questions over lots of documents. If I switch on citations, do I lose the other API features I depend on?*

The three in your title all remain available. Citations in the Claude API, which return the passages that support each claim, work alongside prompt caching, token counting and batch processing, among other API features. For caching, put `cache_control` on the top-level `document` blocks, because generated citation blocks can't be cached directly.

Watch for one exception: structured outputs. A request that enables citations on a `document` or `search_result` block and also includes `output_config.format` (or the deprecated `output_format`) gets a 400 error.